Days, not weeks, is how long a new Claude integration takes at the AI creative platform Magnific, according to VP of Engineering Francisco Castro. He described turning on a new Claude model for all teams as an infrastructure-as-code change, and the switch to Claude Opus as the default needed only a change of configuration. The reason is that all of the company's teams reach models by one route, Magnific's own internal AI gateway.